Code Review is an Anthropic product, enabled in Claude Code settings, that reviews repositories and reports bugs as findings. Anthropic's changelog entry "Code Review is now generally available" announced that it had left research preview and was open to Claude Team and Enterprise organizations. The announcement highlighted two changes that came with the move: reviews that run about 3x faster than they did in the preview, and a review level that is set for each repository separately.